**Letting Claude swap text in a document through MCP**

Simple find-and-replace needs three strings: the document ID (`doc_id`), the text to find (`old_str`) and the replacement (`new_str`). Python's built-in `replace()` does the edit on an in-memory `docs` dictionary:

```python
docs[doc_id] = docs[doc_id].replace(old_str, new_str)
```

Every parameter has a `Field` description, and the one for the search text states the exact-match requirement to the model:

```python
old_str: str = Field(description="The text to replace. Must match exactly, including whitespace.")
```

In an example written for version 1 of the MCP Python SDK, this tool is named `edit_document`.